The Usage and Cost Analytics API, a beta part of Claude Platform, reports an organization's historical token usage and cost. The caller chooses the dimensions for the breakdown, such as model, workspace, API key, or the user or service account behind each request. For a Claude Console organization, the data resembles what appears on the Usage and Cost pages of the Claude Console.